A product engineer has a planning list for a virtual workshop tool: messages, reactions, captions, breakout rooms, a shared drawing board. He wants to know where each one lives in the Zoom Video SDK for Web. According to the partner-built Zoom plugin's video-sdk/web skill in Anthropic's knowledge-work-plugins repository, the main VideoClient object (`client`) hands out a specialized feature client for each job:

- `client.getMediaStream()` covers video, audio, screen share and devices.
- `client.getChatClient()` sends and receives messages.
- `client.getCommandClient()` carries custom commands such as reactions.
- `client.getRecordingClient()` controls cloud recording.
- `client.getLiveTranscriptionClient()` provides live captions.
- `client.getLiveStreamClient()` handles RTMP streaming.
- `client.getSubsessionClient()` manages breakout rooms.
- `client.getWhiteboardClient()` provides the collaborative whiteboard.

The skill warns that `getMediaStream()` works only after `join()` completes and returns undefined before then.